During code review on a golf course's tee-time assistant, a teammate flags the printing step. The Go service lets Claude call tools, receives the final message, and switches on each content block with a case for `TextBlock`. That is the wrong type for this message.

`RunToCompletion` on the Anthropic Go SDK's beta tool runner returns a `*BetaMessage`, whose `Content` is a `[]BetaContentBlockUnion`. Each element is a union that is narrowed to a concrete type with `AsAny()`, and the concrete types are in the Beta namespace. The case must be `anthropic.BetaTextBlock`:

```go
message, err := runner.RunToCompletion(context.Background())
if err != nil {
    log.Fatal(err)
}
for _, block := range message.Content {
    switch block := block.AsAny().(type) {
    case anthropic.BetaTextBlock:
        fmt.Println(block.Text)
    }
}
```

Inside the case, `block` has the narrowed type, so `block.Text` holds the words that the golfer should see.